**Chat feature versus background pipeline: same ZDR terms for both?**

*One of our products lets users give Claude instructions. Another runs Claude behind the scenes, and users have no way to steer it.*

They may be treated differently. Offering zero data retention (ZDR) to your customers in promptable offerings requires two things: accepting the terms and checking which end customers are eligible. Your first product, where users instruct Claude, is the kind to plan those steps for. For the second, where the people using it can't direct or prompt the model, begin by checking whether you need the terms at all. Don't treat that as an automatic exemption, because the check is what settles it.